To judge whether an industry is consolidated or fragmented, one Anthropic research skill looks at top 5 market share. The same analysis maps the value chain to find where value accrues, identifies whether companies run on subscription, transaction, licensing or services models, and reviews capital, regulatory, technical and network-effect barriers to entry. All four checks sit under the Industry Structure heading of sector-overview, part of the market-researcher plugin in the anthropics/financial-services GitHub repository.